`rbac_role_permission_removed` activities in the Claude Compliance API feed (`GET /v1/compliance/activities`) are written per requested permission. A request to remove permissions from an RBAC (role-based access control) custom role produces one activity for each permission it asks to remove, and that count includes any permission the role already lacked. The purpose is that a retry still leaves a complete audit record. As a result, the presence of this activity is not proof that the role held the permission before the request.